**Q: Will Claude proofread a Word doc?**

Yes. With the document open in Microsoft Word, give Claude for Word a prompt such as "Proofread for spelling, grammar, and punctuation." Proofreading is one of Anthropic's example prompts for checking a document's quality with the add-in, which is generally available on Pro, Max, Team, and Enterprise plans.

If you want to approve corrections one at a time, use tracked changes mode, where every edit lands as a revision you can accept or reject in Word's native review pane. Review those revisions before accepting them. Legacy `.doc` files are not supported, so save an older file as `.docx` first.